If an application built on the Claude API lets Claude ask for a new file but has no function that writes one, nothing gets created. This is how the text editor tool is designed to work: Claude knows how to request file operations, and the application is the party that executes them. Developers adopting the tool therefore write handlers for the requests Claude sends, including file creation, directory reading and text replacement.